**`compaction_block_ambiguous` in the Claude Messages API**

`compaction_block_ambiguous` is an HTTP 400 error code of the Claude Messages API. It is returned when the request's `messages` holds more than one `compaction` block with content. The fix is to send only the block that the conversation returned last. The error's `details`, of type `CompactionBlockAmbiguousErrorDetails`, contains:

```
error_code: "compaction_block_ambiguous"
```